`MessageCreateParams` is one of the `Params` classes in the Anthropic C# SDK, which are the objects that describe a request to the Claude API. You build an instance and pass it to the matching client method. `client.Messages.Create` accepts a `MessageCreateParams` and returns a `Task<Message>`, because the SDK deserializes the response into an instance of a C# class.

```csharp
using Anthropic;
using Anthropic.Models.Messages;

AnthropicClient client = new();

MessageCreateParams parameters = new()
{
    MaxTokens = 1024,
    Messages = [new UserMessageParam { Content = "Hello, Claude" }],
    Model = Model.ClaudeOpus5_6,
};

var message = await client.Messages.Create(parameters);
```